**A coworker told me beta headers are leftover version tags and I can strip them from our Claude requests. True?**

No. On Claude Platform, a beta header is what gives a request access to experimental features and new model capabilities before they become part of the standard API. `compact-2026-09-04` is one example. It is the required header for compaction and preserved thinking, the beta Messages API feature where the API summarizes older turns and the thinking blocks in the turns you keep can stay valid on select models, such as Claude Opus 5.5. If your service relies on that feature, keep the header on its requests. In the Python SDK, it goes in the `betas` list passed to `client.beta.messages.create`.